A freelance developer building her first Zoom integration, a booking tool for a yoga studio, keeps running into the question of what her app will be allowed to see and change. The answer is OAuth scopes. The Zoom plugin, a partner-built Claude plugin for planning, building and debugging Zoom integrations, explains them in a reference file at `skills/general/references/scopes.md`, inside `partner-built/zoom-plugin` in the anthropics/knowledge-work-plugins GitHub repository.

That reference defines scopes as permissions requested during OAuth authorization, and says they define what an app can access. Her app's reach therefore depends on which scopes it asks for when it is authorized. For example, `meeting:read` lets an app view meeting details. The reference also advises requesting only the scopes that are needed.